In an A/B test for a drive-through ordering kiosk, both arms carry the same quick-response setting. The Claude Opus 4.6 arm keeps answering, but every call in the Claude Opus 4.7 arm fails. The failing request contains:

```json
"model": "claude-opus-4-7",
"speed": "fast"
```

The `speed: "fast"` setting requests fast mode, which was removed for Claude Opus 4.7 on July 24, 2026. The two models treat it differently: Claude Opus 4.6 falls back to standard speed, whereas `claude-opus-4-7` returns an error with no fallback. That also means the 4.6 arm was not running in fast mode, so the test compared little.

Claude Opus 4.7 itself remained available at standard speed, so dropping the `speed` line restores the arm. To continue using fast mode, the developer has to migrate to Claude Opus 5 or Claude Opus 4.8.